**Keeping an Enterprise Admin API key out of code (Python)**

An Enterprise Admin API key for the beta Claude Tag API, which Claude Enterprise organizations use to manage Claude in Slack, must never be shared or committed to source control. The key is the organization's and outlives its creator's time there. This Python SDK call contains no key, because the key is read from the `ANTHROPIC_API_KEY` environment variable:

```python
client = anthropic.Anthropic()

workspaces = client.beta.organization.claude_tag.slack_workspaces.list()
```